The Binder Gauntlet guide for de novo miniprotein binder design places three checks inside the design loop: missing Trp or Tyr, labile Asn/Asp motifs in the interface, and alanine-heavy stretches that read as hydrophobic on sequence scales. Its back-tests page gives the reason. Each of these problems costs a redesign when it is found at the end, and costs nothing when it is found at round one.